The house move is finished. Lena had let Claude read her Outlook.com mail and calendar for two months to track movers, utilities, and deposits, and now she is tidying up and wants to end that link. Her first thought was to find an administrator, but a private mailbox has none.

The link is Claude's Microsoft 365 connector, which she connected with a personal Microsoft account, as Free, Pro, Max, and Ultra plans allow. Each person consents for their own account, and each person removes access themselves. There are two places to act:

1. In Claude, open Customize > Connectors and disconnect the Microsoft 365 connector.
2. In her Microsoft account, she can also remove the permission she granted.

Disconnecting doesn't change what earlier conversations hold: tool call results in stored chats are retained.